A marketing-copy service lets users prompt Claude freely. Some of its business clients qualify to have safety data stored in the service's bucket, and others don't. The developer had planned to send all traffic through one workspace and skip the feature per request for the clients who don't qualify.

Enterprise Frontier Safeguards (EFS), in beta for customer traffic on Claude Platform, applies to every request in a workspace that has it on. A per-request exception therefore doesn't fit.

Ineligible customers don't receive EFS through the company that serves them. Their requests go through a separate workspace where EFS is off. The developer keeps one workspace with EFS on for eligible clients, whose requests each carry a user profile ID, the identifier of the API record for that client. A second workspace, with EFS off, carries the rest.